A patent-search tool has a "try another model" button that appears after a decline. The developer wants the Claude API to suggest which model the button should use, but the suggestion shows up on some refusals and is missing from others.

That suggestion is `recommended_model`, a field of the refusal's `stop_details` on the beta Messages API. It's present only when the request set `fallbacks`, so requests sent without that parameter never carry it. It is also just a hint: the request might not be valid for the suggested model, so the button's retry has to handle a failure.

Two other fields in `stop_details` are conditional as well. `fallback_credit_token` and `fallback_has_prefill_claim` are present when the request uses one of the fallback credit betas. The tool's parser should treat all three fields as optional.